At the end of each quarter, a freelance translator wants one picture of where his money stands. Some of it is invested, some sits as cash, and some is in savings products, and he would like to ask about all of it in plain language.

If his accounts are at Scalable Capital, the Scalable Capital plugin for Claude covers this review. It lets users review their Scalable portfolios, holdings, performance, cash, transactions, Overnight Savings, fixed-term accounts and market information. The translator adds the plugin from the Claude marketplace on claude.com and authorises the connection, after which Claude can view his account information. He should read the answers with the listing's warning in mind: AI makes mistakes, and Scalable Capital does not review or monitor Claude.